Surprises, approaches that did not work at first, and the design decisions that unlocked the most value from Claude Opus 4.8 are the lessons that Anthropic says Letta and Browserbase share, along with their view of what makes the model uniquely capable for their use cases. A Q&A with two product builders and an Anthropic team member accompanies these topics. All of it belongs to the Anthropic webinar "Building Agents with Claude Opus 4.8: Live Demos with Letta and Browserbase."